**Q: I'm building an internal dashboard that shows our Claude Enterprise members, pending invites, groups and roles. It never changes anything. Is there one permission that reads all of it?**

Yes, `read:org_audit`. It is a read-only scope for Enterprise Admin API keys, and a key that holds it can call every user management `GET` endpoint for a Claude Enterprise (claude.ai) organization. That includes members, invites, groups, group members and custom roles.

The alternative is to combine two narrower scopes: `read:members` for members, invites and custom roles, plus `read:rbac_groups` for groups. Should the dashboard later need to make changes, `read:org_audit` won't be enough. Member and invite `POST` and `DELETE` calls need `write:members`, and the group equivalents need `write:rbac_groups`.